**Q: I keep seeing "skills" mentioned for Claude Code. What are they, physically? A plugin? A setting?**

A skill in Claude Code is a folder holding instructions and resources, which Claude Code can discover and draw on so that it handles a particular task more accurately. The core of the folder is a file named `SKILL.md`. At the top of that file is frontmatter, a short metadata block, and it carries two fields: a `name` and a `description`. To make one, you create the folder, write the `SKILL.md` in markdown, and give it those two fields. A skill for reviewing pull requests might be named `pr-review`, with a description saying that it checks code quality in PRs.